Jerome runs Claude for Government for an environmental agency with several organizations. To learn where a new field scientist would end up, he has been planning to ask her to sign in and tell him what she sees. He also can't find where to manage the rules based on directory groups.

Both answers are on the full Identity and access page. Routing rules, which decide the organization a person lands in at sign-in, can match directory groups that the identity provider has pushed over SCIM. Those group rules are managed on Identity and access, while the tenant setup wizard's Routing step has a form for email-domain rules.

The same page includes a preview tool. Jerome can test the scientist's email address with it and see where she would land, without involving her.